The Anthropic Software Directory Terms and the Software Directory Policy govern listings in Anthropic's directory, the catalog of plugins and connectors that people browse inside Claude. Every listing is subject to both documents, whether it is a plugin bundle or an MCP connector. The Terms are published at https://support.claude.com/en/articles/13145338-anthropic-software-directory-terms and the Policy at https://support.claude.com/en/articles/13145358-anthropic-software-directory-policy.